**Enterprise-managed auth in MCP Inspector: can I authenticate the client with a key instead of a secret?**

Yes. Set **Resource AS Client Private Key** (`oauth.clientPrivateKey`) to a PKCS#8 PEM or a private JWK. When the Inspector then redeems the ID-JAG (the grant it gets in exchange for your enterprise IdP sign-in) at the resource authorization server, it authenticates with `private_key_jwt` from RFC 7523 and sends no client secret.

The order of preference is fixed:

- With a private key set, the redemption uses `private_key_jwt`.
- With no key, a configured client secret is used.
- With neither, the client is public.

The Inspector treats the private key as a secret and keeps it in the secret store, the same way it keeps a client secret.